An engineer reading a sample migration plan notices something odd. The plan says that combining subagents comes before absorbing them into the main agent, yet its first item does the opposite. She wonders whether it is a mistake.

It was deliberate. In the support-desk example run of 2026-10-08 in Anthropic's single-agent-loop-kit repository, the worklist's default order is merges first, then folds, then as-tool changes. A merge combines subagents, and a fold moves a subagent's work into the main agent. By default, the merge of `orders` and `shipping` would have been first.

The person running the audit asked for the `returns` fold to go first as `v1`, the first numbered variant. The plan recorded this in a note above the list, saying that the order "is the person's, not the default". The orders and shipping change became `v2`.